**For each streamed Claude call I want one log row: message ID, stop reason, output tokens. Can a single event give me all three?**

In Anthropic's example Claude Messages API stream, you read them from two events. The ID, which looks like `msg_...`, is in `message.id` of the opening `message_start` event. The stop reason and output token count come near the end, in `message_delta`:

```
event: message_delta
data: {"type":"message_delta","delta":{"stop_reason":"end_turn"},"usage":{"output_tokens":12}}

event: message_stop
data: {"type":"message_stop"}
```

Save the ID when the stream opens, then take `delta.stop_reason` and `usage.output_tokens` from `message_delta`. The final `message_stop` event follows directly and contains nothing except its type, so it can tell you when to write the row but supplies none of the values.